**Q: I'm matching on error codes from the Claude Messages API. The one for going over the document text limit is `document_text_limit_exceeded`, right?**

Right. The `DocumentTextLimitExceededErrorDetails` object in the Claude Messages API carries that exact string in its `error_code` field:

```json
{ "error_code": "document_text_limit_exceeded" }
```

Other error details objects use the same `error_code` field with their own values. `ImageDimensionsTooLargeErrorDetails`, for example, carries `"image_dimensions_too_large"`, and `MediaDownloadFailedErrorDetails` carries `"media_download_failed"`. Comparing `error_code` with `"document_text_limit_exceeded"` tells the document text limit error apart from those.